**How to tidy up and share skills in Claude Code 2.1.359**

Version 2.1.359 of Claude Code, released January 5, 2027, added several tools for managing skills. Run `claude --version` first to confirm which version is installed.

1. **Switch off bundled skills you don't use.** Open `/plugin` and go to the Built-in tab. The release placed the bundled skills there, among them `/code-review`, `/loop` and `/batch`, and you can turn off the ones you don't want.

2. **Send a skill to your claude.ai account.** Open `/skills`, select one of your own skills or one of the project's, and press Ctrl+Y. Once uploaded, it is usable in claude.ai and in Claude Code on your other computers.

3. **Keep the uploaded copy current.** If you later edit that skill locally, Claude Code shows a notice that the saved skill has changes on your computer. Ctrl+Y updates it with one key.

4. **Answer the keep-or-delete question.** The release introduced a background check that looks for skills, plugins and marketplaces whose source is no longer available, and asks whether each should be kept or deleted. It runs in interactive sessions that have auto-update on. To do its work it contacts each source's host, and for private repositories it can use your git login. `CLAUDE_CODE_DISABLE_NONESSENTIAL_TRAFFIC` turns it off.

5. **Look for encoding warnings.** Run `/status`. Since this release it warns about skills and agents saved as UTF-16. For those two kinds of file the warning appears in `/status`; for CLAUDE.md and rules saved as UTF-16 it appears both there and at startup.